`sshHostSandboxUnavailable` is a managed configuration key for Claude Desktop, added in v6.28899.2 (2026-11-19) and marked Beta. It decides what happens when the sandbox cannot start on an SSH host. The key is an enum with two values, `warn` and `refuse`. Administrators who deploy through MDM (plist or registry) use the name as written. For non-MDM users or Bootstrap remote configuration, the JSON form nests it under `codeSurface`:

```json
{
  "codeSurface": {
    "sshHostSandboxUnavailable": "<warn|refuse>"
  }
}
```